Opening a message, opening a block, adding to it, closing it, updating the message and closing the message are the six things a Claude API stream reports. A content block is one unit of the response, such as text or a tool call. Each report has its own event type, which Python SDK code reads from `event.type`.

| What happened | Event type |
| --- | --- |
| The message began | `message_start` |
| A block began | `content_block_start` |
| A block received more content | `content_block_delta` |
| A block finished | `content_block_stop` |
| The message as a whole was updated | `message_delta` |
| The message finished | `message_stop` |